**Q: I've covered stocks for years and most automated earnings summaries I see are vague strategy talk. What does the S&P Global equity research tear sheet ask for in its earnings recap?**

A: Recent Earnings Highlights, in the equity research template of the S&P Global tear-sheet skill (anthropics/financial-services), states the quarter and date, for example "Q3 FY2025 — October 2025", and gives 3-4 bullets written with an investment lens. The skill's view is that this audience wants segment-level specifics, not strategic themes. The bullets cover segment-level performance, meaning which business lines accelerated or decelerated, and margin trajectory, meaning any commentary on cost structure or profitability trends.